**Q: What do I pass to `ant` so that my research agent can search and read the web? And what about agents that have no reason to go online?**

Web access is configured inside the `agent_toolset_20260401` tool when you create the agent with Anthropic's `ant` CLI. Agents are a beta resource, so the command starts with `beta:`. In the tool's `configs` list, enable both `web_fetch` and `web_search`:

```sh
ant beta:agents create \
  --name "Research Agent" \
  --model '{id: claude-opus-5-6}' \
  --tool '{type: agent_toolset_20260401, default_config: {permission_policy: {type: auto}}, configs: [{name: web_fetch, enabled: true}, {name: web_search, enabled: true}]}'
```

For an agent whose work doesn't involve the web, keep the same two entries and turn them off:

```sh
--tool '{type: agent_toolset_20260401, default_config: {permission_policy: {type: auto}}, configs: [{name: web_fetch, enabled: false}, {name: web_search, enabled: false}]}'
```